Tokens used, cost accrued, active time and server tool calls are four measures of what a Claude Managed Agents session has consumed, and a single event reports them together as running totals. Cost appears as `list_cost`, time as `active_seconds`, and tool calls as `server_tool_use`, next to the cumulative token counts. For a session that runs under a spending cap, the same payload echoes `budget`, which lets a client compare spend with the limit in one place. The event that carries this snapshot is named `session.usage`.